To catch dangerous code patterns before they land in a file, the check has to happen ahead of the change itself. One Claude marketplace plugin does this by intercepting Claude's Write, Edit, and MultiEdit operations and scanning the code first, before anything is applied. The mechanism is the security reminder hook in the Security Guidance plugin.